An e-learning company is moving its course-authoring agent to another cloud and hasn't settled on which. The agent depends on old tool output and old reasoning being dropped automatically, and the architect needs to know where that is offered.

The feature is context editing, and it is in beta on each of these platforms: the Claude API, Amazon Bedrock, Amazon Bedrock (bedrock-runtime), Claude Platform on AWS, Claude Models on Google Cloud (both Anthropic managed and Google managed), and Microsoft Foundry. Its beta header is `context-management-2025-06-27`. Any platform on that list offers the feature, so the choice can rest on other factors.

Context editing is eligible for zero data retention (ZDR), with restrictions applying to Covered Models. Its two kinds of edit, tool use clearing and thinking clearing, are applied in real time.